Project notes that need finding, spreadsheet data that needs extracting, meeting materials that need preparing and files scattered around a Drive that need organizing are all jobs a user might bring to Claude. Those four uses are the ones given for connecting Drive to Claude, and they appear in the Claude marketplace listing for Google Drive.